Luis keeps a note telling teammates to install dependencies before asking Claude Code for help, whether on a laptop or in the cloud. People forget, and tests fail.

A SessionStart hook replaces the note. It is setup committed to the repository, in `.claude/settings.json`, that runs in both local and cloud sessions each time a session starts or resumes. That adds startup latency, so Luis should skip work that's already done.

Two cloud cases ignore a repository's hooks: an Anthropic-hosted session with several repositories, and a project's cloud threads. In Anthropic-hosted environments, a setup script installs dependencies for those; for threads in a self-hosted environment, use a hook in the runner host's settings. Install hooks also fail under **None** network access, and Bun doesn't work correctly with the Anthropic-hosted security proxy.

Cloud sessions need Pro, Max, Ultra, Team, or an Enterprise seat including Claude Code.